# Worked Example: Evaluating a Code Generation Prompt

Suppose a developer using Claude on Google Cloud's Vertex AI has a prompt that generates Python, JSON or regex. This walkthrough uses the Python method from Claude Academy's Vertex AI course.

**Step 1: set the criteria.** Before writing any grader (a component that scores model output), the developer defines what good output means. Format requires only Python, JSON or regex, without explanation. Valid Syntax requires that the code be syntactically correct. Task Following requires accurate code that directly addresses the user's task.

**Step 2: assign graders.** Format and Valid Syntax go to code graders, which check output programmatically. Task Following goes to a model grader, an AI model whose flexibility fits that judgment better. The code below wires in the model grader only.

**Step 3: run and average.**

```python
from statistics import mean

def run_test_case(test_case):
    output = run_prompt(test_case)
    model_grade = grade_by_model(test_case, output)
    score = model_grade["score"]
    reasoning = model_grade["reasoning"]
    return {
        "output": output,
        "test_case": test_case,
        "score": score,
        "reasoning": reasoning
    }

def run_eval(dataset):
    results = []
    for test_case in dataset:
        result = run_test_case(test_case)
        results.append(result)

    average_score = mean([result["score"] for result in results])
    print(f"Average score: {average_score}")

    return results
```

For every test case, `run_prompt` generates an output and `grade_by_model` returns the grader's evaluation, from which the score and reasoning are extracted. `run_eval` collects the results and averages the scores.

**Step 4: read the number.** If three illustrative test cases scored 7, 9 and 8, the average would be 8. That figure is an objective metric of the prompt's performance, and it is the number the developer works to raise.